**Q: HTTP MCP server in my Claude Code plugin throwing status codes and timing out. Where do I look?**

Start from the status code. The plugin-dev toolkit's reference on MCP (Model Context Protocol) server types pairs four HTTP errors with an action:

- A 401 means you should check the authentication headers.
- A 403 means you should verify permissions.
- A 429 means you should implement rate limiting.
- A 500 means you should check the server logs.

Timeouts get separate advice in the plugin-dev reference. Increase the timeout if that is needed, check how the server is performing, and optimize the tool implementations.